"No repositories" is what a DevOps analyst's dashboard shows for a new Claude Code agent, but the team that created it insists they granted several. Her dashboard prints that label whenever the list of URLs is empty.

The data comes from the `ccr_agent_created` activity in the Claude API's compliance activity feed, `GET /v1/compliance/activities`. An empty `default_source_urls` list has two meanings, and `omitted_source_url_count` tells them apart. It counts default repositories that were left out of the list because they could not be safely rendered as a credential-free URL. An empty list with a zero count means the agent was created without default repositories. An empty list with a non-zero count means repositories were granted but could not be displayed.

```python
if not activity.get("default_source_urls"):
    hidden = activity["omitted_source_url_count"]
    label = "granted, not displayable" if hidden else "none"
```